**Pointing an MCP prompt at a specific document**

To make a server-side formatting prompt work on `plan.md`, a Model Context Protocol (MCP) client puts the file name in the arguments dictionary under the parameter name that the prompt expects. The server interpolates that value into its prompt template. If the prompt is `format_document` and its parameter is `doc_id`, a Python client calls the method below with `prompt_name` set to `"format_document"` and `args` set to `{"doc_id": "plan.md"}`.

```python
async def get_prompt(self, prompt_name, args: dict[str, str]):
    result = await self.session().get_prompt(prompt_name, args)
    return result.messages
```